The fail-closed `.catch` handler for a Claude Code policy mod sits on the `plugin.register` hook, which runs when another mod is about to load. Here `checkMod` is the named function that holds the policy check, and the handler runs when it throws:

```javascript
export function register(on) {
  on('plugin.register', checkMod).catch(async ($, e, next) => {
    if (e.tier !== 'user') return next(e)
    if (e.provides && !next.called) return next({ ...e, provides: { ...e.provides, modules: [] } })
    return { refuse: 'Acme policy check failed, so this mod was not loaded' }
  })
}
```

It passes on mods outside the `user` tier, empties `provides.modules` for an unchecked user mod (`e.provides` requires v2.1.326 or later), and otherwise refuses. The pattern covers a throwing check, but it can't be relied on for one that exceeds its time limit.